Uploading content for translation and following up on it is part of what Claude can do in a localization project from a conversation. Two upload tools are named `create_file_uploads` and `create_asset_uploads`, while `get_file_status`, `get_file_content` and `get_job` concern files and jobs. These five tools belong to the General Translation connector on the Claude marketplace, which connects Claude to General Translation, an AI localization platform for software teams.